**Q:** A customer's new finance hire tried to approve and we got `user_profile_already_linked` with "This user profile already has an active connection." What should I ask them?

**A:** Ask whether they want to move to another Claude organization. In Claude Platform linked billing (beta), that text means the profile you sent is linked to another organization, and the person might be signed in to an account that can't approve for it. Ask before unlinking, because unlinking stops billing this profile's customer.

If they want to stay, keep the connection. Any approval you still need comes from someone with the Admin or Billing role in the linked organization, using the same profile. If they want to move, follow the procedure for moving a customer to another organization.